**Who writes MCP's Security Best Practices entries**

Entries in the Security Best Practices guidance for the Model Context Protocol (MCP) have to be written and reviewed, and outside organizations such as CoSAI and OWASP GenAI need a liaison for MCP-specific content. Both jobs, the authoring and review as well as the contact with external bodies, are in scope for the MCP Security Interest Group.